**No choice to make about where to work**

Sparing users a decision about where to get work done is the effect Anthropic gives for a product change noted on its Claude for Financial Advisors page. Pro and Max are the plans the rollout is reaching, and Anthropic says more will follow. People on other plans will get an in-product walkthrough of the update. The change itself is that what was called Claude Cowork is now simply Claude.